**Q: We don't self-host our sandbox, so I figured custom tool results in Managed Agents can't be faked. True?**

Not true. The risk exists in any Claude Managed Agents (beta) environment. With async tools, the agent calls tools from scripts, and a script can send a custom tool's result itself. What it needs is a call that can use a credential that the API accepts for `user.custom_tool_result`, the event that carries a custom tool's result.

For that reason, a result reading "approved" is not proof that anyone approved. Record approvals from the approver directly, and check that record in your code that performs the action, or set `always_ask` on the tool that performs it. Keeping credentials away from scripts matters too, since a script can act with any credential that its calls can use.